Grading scripts at a tutoring company need a single letter for each multiple-choice item, yet Tomás keeps stripping explanatory sentences out of Claude's answers with regular expressions.

The Claude Messages API offers prefill for this. If the input `messages` end with an `assistant` turn, the response `content` continues directly from that turn, which constrains the output. Given these messages:

```json
[
  {"role": "user", "content": "What's the Greek name for Sun? (A) Sol (B) Helios (C) Sun"},
  {"role": "assistant", "content": "The best answer is ("}
]
```

the response `content` might be:

```json
[{"type": "text", "text": "B)"}]
```

The reply picks up after the open parenthesis, so Tomás reads the letter from the start of the text. Prefill is not available on every model: on models that don't support it, a request ending with a partial `assistant` response returns a 400 error, so he must confirm his chosen model supports it.